The **Libraries** setting in a custom role on Claude Enterprise plans affects who can set up the Microsoft 365 connector. When a member's custom role sets **Libraries** to **Can manage**, that member can add the connector for the organization and limit its tools, the same two tasks that an Owner or Primary Owner performs. This covers the Claude side of setup. Approval for the Microsoft tenant still comes from a Microsoft Entra Global Administrator.